Two roles share the work of **Check each tunnel**, the certificate and token check for MCP tunnels in Claude Enterprise. The engineer who runs the tunnel stack produces a list of the certificate authorities (CAs) that should be on the tunnel and hands it over. The Owner then opens the tunnel's page, compares **Certificates** with that list, and checks each token.